**We have a connector listed in Claude, but people without an account on our service drop off at our login screen. Can they create one using their Claude account instead?**

Yes. Sign-up from a connector, part of the beta feature for signing in with Claude, exists for this case. A new user can register for your application with their Claude account at the moment they add your connector in Claude. When the person adds it from the Connectors Directory, or from a suggestion that Claude makes in chat, a dialog box appears with a **Continue with Claude** option. You build the server side, including an OAuth app in the Claude Console, and your listing has to meet the eligibility requirements.